**Proxy-only egress and `localhost` names (Claude apps gateway)**

Proxy-only egress (v2.1.277 or later), in which the Claude apps gateway sends unresolved hostnames to a forward proxy, makes the gateway refuse `localhost`-style names. A telemetry collector or identity provider running on the pod's own loopback therefore needs an address that the proxy can reach. In the proxy, allow every destination the gateway needs, including an internal collector and any host that is configured by IP address.